Freelancer Dario juggles five client repositories on one laptop. He has a checklist reminding him to register his favorite plugin catalog again each time he opens a new project folder.

He can drop that checklist item. Claude Code tracks fetched marketplaces, the places plugins are installed from, in `known_marketplaces.json` under `~/.claude/plugins/`. Exactly one such file exists per user, not per project, so a marketplace Dario adds while working in one repository is available in all the others.

The file is also useful when he wants to inspect what Claude Code has fetched. Each marketplace record carries four fields: `source`, `installLocation`, `lastUpdated`, and `autoUpdate`. Opening it in any editor shows him every marketplace Claude Code has fetched for him, regardless of which client project he was in when he added it.